**Briefing for CFOs and tax counsel: PE risk in the international-expansion skill**

The employment-legal plugin in Anthropic's claude-for-legal repository has a skill, international-expansion, that sends certain issues to finance leadership and tax counsel. Chief among them is permanent establishment (PE) risk, the possibility that a role creates a taxable presence in a country.

*Why it reaches you.* In the skill's account, scaleups handle international hiring sloppily because no one owns the full picture. PE risk is Legal's blind spot, although Legal knows the employment-law questions. Finance knows the cost model but misses employee-representation triggers, and HR knows comp benchmarks but not Day 1 compliance requirements.

*How it surfaces.* The intake asks which roles are being hired, noting that job function matters: an engineer writing code and a sales rep closing deals bring different legal exposure. Unanswered intake questions count as useful data too. Claude is to raise an explicit flag for sales, business development, account management, or anyone authorized to negotiate or sign contracts on the company's behalf:

> PE Risk: [Role type] may create a taxable permanent establishment in [country] even before a legal entity exists. This is a tax question, not an employment question. Tax counsel must assess before the first hire.

*What you will be asked.* The skill drafts four questions. One applies only to PE-risk roles: whether they create a taxable permanent establishment and, if so, whether the entity timeline changes. The others concern the EOR (employer of record) route: the headcount at which an entity becomes more cost-effective, given EOR markup, setup costs and ongoing compliance burden; the transition risks for employees on the EOR if the company converts to an entity later; and the preferred provider for the country, including whether its local compliance track record has been vetted.